**Does the bracketed part of the requirement need editing for 1.x?**

A developer upgrading the Claude API's Python SDK from 0.x may wonder whether a dependency line with square brackets needs a new name inside them. It does not. Only the version specifier is rewritten, so a compatible-release line for a Vertex project becomes:

```text
anthropic[vertex]~=1.0
```

That holds for each of the package's extras, the optional dependency groups named in brackets: `anthropic[vertex]`, `anthropic[aiohttp]` and `anthropic[bedrock]` carry over to `anthropic` 1.x as they were.